**`item_id` entries in a Safety Case's `transcripts`**

Each entry in a Safety Case's `transcripts` array carries an `item_id`, such as `msg_01XFDUDYJgAACzvnptvVoYEL`, that points to one flagged message. A Safety Case is a review that Anthropic sends to your organization, and the case object names its flagged messages without holding their text. To investigate, send each `item_id` in a message read through the Safety Cases API, a beta part of the Compliance API.

```json
"transcripts": [
  {
    "item_id": "msg_01XFDUDYJgAACzvnptvVoYEL",
    "user_profile_id": null
  }
]
```